Breakdowns by claude.ai project and by project tag in the Usage and Cost Analytics API are open to Claude Enterprise organizations and to no other kind. The feature is in beta, and its beta header is `analytics-usage-cost-2026-08-24`. A project tag is a key-and-value label, for example `cost_code` with `CC-4410`, that the organization sets on a project. Claude Console organizations use the same Usage and Cost Analytics API differently: they break their cost down by workspace.